**The cap is 100 sessions per dream, so my plan was to max it out on the first attempt. Any reason not to?**

Hold off on that. For dreams in Claude Managed Agents (research preview), the recommended approach is to begin with a small batch of sessions and scale up once you're satisfied with the curation quality. Cost rises roughly linearly with the number and length of input sessions, so a first run at 100 means a larger bill before you've seen a result. Run a few sessions, then review the output memory store with the Memory Stores API or in the Claude Console. The input store is never modified, so you can discard an output you dislike and try again.